A weak or absent element in an IP assignment belongs at the top of the memo, marked 🔴 or 🟠 and paired with specific replacement wording. Five elements are tested this way: whether the assignment is in the present tense, how far its scope reaches, whether moral rights are waived, whether further assurances are promised, and what pre-existing IP is carved out. Together they make up the assignment gap check that Claude runs under `ip-clause-review`, a skill in the `ip-legal` plugin that Anthropic publishes in claude-for-legal.